A publisher's manuscript-editing service has used the Claude API for a while, with several workspaces, uploaded style guides and past batch jobs. The company then subscribes to Claude through Google Cloud Marketplace, and the lead developer finds none of that material on the new account.

Nothing was lost. Setting up Claude Models on Google Cloud (Anthropic managed), the Anthropic-operated Claude API reached through a Google Cloud project, creates a new Anthropic organization, separate from any that the company already has. Workspaces and Console settings don't carry over. Files, skills, batches and Managed Agents resources stay in the old organization.

The migration plan therefore treats the new organization as a fresh start for those resources. The developer looks up the workspace ID, which starts with `wrkspc_`, under Settings > Workspaces in the new organization's Claude Console, and sets up again there whatever settings, files and skills the service depends on.